Keeping Claude Code from running on an SSH host without the organization's launcher calls for the administrator's own controls on that host. Claude Desktop can't guarantee it for Amazon Bedrock SSH sessions, because what it knows about the corporate launcher comes from the host, seen through the signed-in account. Two things stay unverified as a result: whether a host that reports no launcher truly lacks one, and whether the launcher that a host names belongs to the organization.